Builds started failing in one of Lucía's Claude Code cloud environments, and she wants to know whether today's setup script is the same one that the environment was created with. She searched the activity history for the script's text and found nothing.

The Compliance API feed (`GET /v1/compliance/activities`) never records the init script, which Claude Code calls the setup script. For an Anthropic-hosted environment, the `anthropic_cloud` config gives two stand-ins. `init_script_sha256` is the lowercase hex SHA-256 digest of the script's UTF-8 bytes, or the digest of the empty string when no script is set. `init_script_size_bytes` is the size in bytes, or 0 with no script. Both may be absent on activities recorded before the fields were introduced.

Lucía matches the `environment_created` event to the live script in Python:

```python
import hashlib

digest = hashlib.sha256(script.encode("utf-8")).hexdigest()
same = digest == config.get("init_script_sha256")
```